`credential_type` is a required field of the `claude_code_credential_revoked` activity in the Claude Compliance API (`GET /v1/compliance/activities`). It names the kind of Claude Code credential that the revoked target identifies, when known, and takes one of five values: `agent_proxy_key`, `runner_pool_key`, `runner_token`, `session_token` or `unspecified`. The field describes the target alone. A subject-targeted revocation cascades to every credential delegated from the target, whatever kind each one is, so `credential_type` is not a list of everything the cascade reached.